Amara builds an assistant for a freight company that checks the status of forty shipments at a time. Each lookup goes back to the model, which reads the result and asks for the next one, so her loop spends most of its time shuttling messages.

Programmatic Tool Calling (PTC) on the Claude API changes that pattern. With PTC, Claude writes code that calls the tools programmatically, and that code runs inside the Code Execution environment. A round-trip through the model is no longer required for every tool invocation. For Amara, Claude can write code that calls her shipment tool for all forty IDs, instead of being consulted between each call. The Claude Cookbook tutorial on PTC, published November 24, 2025, demonstrates the technique in Python with the model `claude-sonnet-4-6`.